**I'm backfilling a report from old Managed Agents sessions, and the early tool events don't say which policy applied. How should I classify them?**

Claude Managed Agents tool-use events recorded before the `evaluation` field existed have no such object, so the policy name has to come from `evaluated_permission`, the outcome of the permission check. Map them this way:

- `evaluated_permission: "allow"` with no `evaluation`: read it as `always_allow`.
- `evaluated_permission: "ask"` with no `evaluation`: read it as `always_ask`.

Age is not the only reason for the object to be missing. An event also lacks `evaluation` when the agent named a tool that wasn't enabled in the session; in that case the server denied the call without evaluating any policy, and `evaluated_permission` is `"deny"`.